Service incidents are disruptions in which Claude is unavailable or significantly degraded for all or most users. They represent actual technical problems with Claude's systems, unlike capacity constraints, which are normal handling of high demand. Confirmed incidents are listed at status.claude.com, which provides real-time updates on the scope, impact, and resolution progress of any incident that is active.